**List Academy Enrollments (Claude API)**

List Academy Enrollments is an endpoint in the Academy group of the Claude API's organization endpoints. It uses the GET method at this path:

```
GET /v1/organizations/academy/enrollments
```

A call to it lists the Academy Enrollments of the organization's members. An Academy Enrollment is the entry that shows how far one member has progressed in one Claude Academy course, so the endpoint reports on course progress among the people who belong to the organization.